**Q: Binder Gauntlet PD-L1 back-test: how many real binders did it find?**

Counting each antibody once, five of nine known binders scored with the binder anchors on the mean ipSAE interface confidence of three programs (ESMFold2 fast, ESMFold2 full with alignment, Protenix with alignment). They were natural and engineered PD-1 (0.83, 0.84), avelumab's Fv, or antibody variable region (0.83 and 0.82 in its two orientations), the de novo binder DBL2_02 (0.81) and BMS-936559's Fv (0.64, 0.68). A sixth, the de novo binder DBL1_03, was marginal at 0.34: the full ESMFold2 configuration placed it on all five seeds (0.57–0.66), and neither other program placed it. Six of nine binders therefore sat above every negative, DBL1_03 by only 0.10.